`pytest` is the test runner named in the CLAUDE.md file of the anthropics/claude-agent-sdk-python repository, home of the Claude Agent SDK for Python. Pointing it at the `tests/` directory runs every test. Giving it the path of one file, such as `tests/test_client.py`, runs that specific test file.

```bash
# Run all tests
python -m pytest tests/

# Run specific test file
python -m pytest tests/test_client.py
```